Three tickets for a sewing-pattern helper are labeled "plumbing, skip testing". One reuses repeated request content, one shows the reply as it is being written, and one sets a cap. The developer reasons that only prompt edits need a quality review.

On the Claude API these are caching, streaming and limits, and none of them is exempt from checking in latency work, because every workload differs. Calling any of the three "free" or "safe" is a mistake until the project's eval, its quality test, shows that quality held on this sewing helper's own workload. A win also needs a measurement showing that the wait fell, taken beside the current setup in the same run. For the limit, a count on recorded runs is the cheapest route that can see the change. Without an eval, the three tickets remain proposals, and any timings are labeled "quality not checked".